Before a benchmark run, Soo-jin exported `CLAUDE_CODE_EFFORT_LEVEL=auto` so that Claude Code would leave the effort level (the trade between token spend and capability) to the API's default. Now she wants evidence that it worked.

Typing `/effort status` at the Claude Code prompt gives the answer, in one of two forms:

* `Effort level: auto` means Claude Code is sending no effort level.
* `Effort level: auto (currently <level>)` means a level is still going out, and a cap on effort needs lifting to stop it.

Her version matters when reading this output. Releases earlier than v2.1.304 printed `Effort level: auto (currently high)` even when nothing was being sent. If Soo-jin sees that line on an older install, it doesn't show that her variable failed. On v2.1.304 or later, she can read the two forms as listed.